A developer at a delivery company is stress-testing a postal code tool on her MCP server. The tool declares `zip` as a string, and she wonders whether digits typed on the command line will arrive as a number.

In an MCP Inspector load test, a `--tool-arg` value with no placeholder is typed by the tool's `inputSchema`, the schema describing its arguments, exactly as in a single `tools/call`:

```bash
mcp-inspector --cli <server> --method tools/call --tool-name lookup \
  --tool-arg zip=10001 --load --load-requests 1000
```

Because the property is string-typed, `zip=10001` reaches the server as `"10001"`. This rule covers only values without a placeholder. If she replaced the digits with exactly one numeric placeholder, such as `{{rand:1-50}}`, the Inspector would send that value as a number.